A request that resumes an earlier Claude Messages API stream can itself fail partway through streaming. The fix is to repeat that request, keeping the token it carried unchanged. For example, a client that resumed a long response with a resumption token and then saw the stream fail resends the resuming request with that identical token. This rule applies when the request enables Resumable Messages, which is a beta feature.